**Q: My fingers keep typing `ant list models` and `ant create message`. Which word goes first in the Claude API's `ant` CLI?**

The resource goes first and the action second, so the order you're typing is reversed. Every `ant` command has this shape:

```text
ant <resource>[:<subresource>] <action> [flags]
```

Listing models is therefore `ant models list`, and sending a message starts with `ant messages create`. When one resource sits inside another, colons join the names. A session's events, which are in beta, look like this:

```bash
ant beta:sessions:events list --session-id session_01...
```

If you can't recall a resource name, `ant --help` shows all of them. Once you have the subcommand, add `--help` after it, as in `ant models list --help`, to see the flags it accepts.